Seeing Claude Code's sandbox come up without an error tells you nothing certain about whether your configuration took effect. A launch with no `--settings` flag and no `~/.srt-settings.json` file still goes ahead, with the network blocked and writes limited to built-in paths that include `~/.claude/debug`, `~/.npm/_logs`, and `/tmp/claude`. This fallback is how the sandbox runtime behaves, meaning the beta research preview package `@anthropic-ai/sandbox-runtime` that you start with `srt claude`.